**Q: With Polar Analytics, my business definitions and exclusions only get applied to some queries, correct?**

No, that differs from what Polar claims. On the Claude marketplace listing for the Polar Analytics plugin, Polar says that it applies three things to every query: your business definitions, your exclusions and your attribution logic. Polar presents this as its fix for what it calls the "different answer every time" problem, and it says the plugin eliminates that problem. The claim is Polar's own. It fits with the rest of the listing, which describes a unified semantic layer with validated metrics, custom business rules and cross-platform attribution, and says that answers rest on consistent, reconciled data instead of raw API pulls.